Printing Claude's answer in TypeScript takes a loop, because the response content arrives as blocks. Check that `block.type === "text"` before reading `block.text`:

```typescript
const client = new Anthropic();

const message = await client.messages.create({
  model: "claude-opus-5-6",
  max_tokens: 1024,
  messages: [{ role: "user", content: "Say hello there!" }]
});

for (const block of message.content) {
  if (block.type === "text") {
    console.log(block.text);
  }
}
```

The blocks live in `message.content`. The awaited method that produces the message is `client.messages.create`, the basic request call of the Anthropic TypeScript SDK.